`client.getMediaStream()` is the entry point for camera and video operations in the Zoom Video SDK for Web, where `client` is the `VideoClient`. On the Stream it returns, `startVideo()` and `stopVideo()` turn the camera on and off, `attachVideo(userId, quality)` and `detachVideo(userId)` attach and detach a user's video, and `switchCamera(deviceId)` changes cameras. The Zoom plugin's singleton hierarchy guide lists the paths as follows:

```javascript
client.getMediaStream().startVideo()
client.getMediaStream().stopVideo()
client.getMediaStream().attachVideo(userId, quality)
client.getMediaStream().detachVideo(userId)
client.getMediaStream().switchCamera(deviceId)
```